**Dedicating a Claude Code self-hosted runner to one person**

*Can I reserve a runner for a particular teammate from the moment it starts?*

Yes. Normally the self-hosted runner, which executes Claude Code cloud sessions on your hosts, locks to an account on its first session. `--lock-to-account <id>` (environment variable `SELF_HOSTED_RUNNER_LOCK_TO_ACCOUNT`, unset by default) pre-locks it at startup instead. The value is an email address or a `user_...` ID in the environment's organization.

```bash
claude self-hosted-runner \
  --environment-secret-file /etc/claude/secret \
  --lock-to-account dana@example.com
```

One exception matters if your team uses Claude Tag: its channel sessions have no account, so a pre-locked runner never picks them up. Self-hosted environments are in public beta on Team and Enterprise plans.